It would be a mistake to assume that only the nine models with preserved thinking can have earlier reasoning dropped over account standing. The Claude API can discard a thinking block when the other account that produced it is no longer in good standing; the request succeeds and the model replies without that reasoning. One Opus version is covered by this rule despite having no listing for preserved thinking (the feature deciding which returned blocks are usable): Claude Opus 5.